K-12 educators often hold student data in scattered pieces, and that data is sensitive. Converting it into insights that educators can act on, under strict privacy standards, is the purpose of the AI tools described in an Anthropic case study about a small North American education company. That company is Panorama. It builds on the Claude Platform and accesses Claude through Amazon Bedrock, with Amazon Web Services (AWS) as its partner.